**Q: What tools does the HealthEx plugin give Claude? Just the names, please.**

HealthEx, the Claude marketplace plugin that connects Claude to a user's health records, provides nine tools:

- `get_health_records`
- `get_medications`
- `get_lab_results`
- `get_vitals`
- `get_allergies`
- `get_immunizations`
- `get_conditions`
- `get_care_plan`
- `search_health_data`

Eight of the nine names begin with `get_`. After the general `get_health_records`, seven are named for a particular kind of health information: medications, lab results, vitals, allergies, immunizations, conditions and the care plan. The ninth tool, `search_health_data`, is the only one in the HealthEx set whose name starts with `search_`.